Letting a colleague read one of your conversations in a classic Claude project on a Team or Enterprise plan takes a deliberate action, because project chats start out unshared. What the colleague sees is a snapshot: every message up to the moment of sharing, with artifacts included, and by default nothing sent later. To produce the link, click "Share" at the chat's upper right corner and confirm with the "Share" button in the pop-up.